A podcast ad-placement service keeps one environment variable holding `claude-haiku-5-5` and expects to reuse it when a new pipeline goes live on Amazon Bedrock.

Bedrock is the one platform where the latest Claude models carry IDs that differ from the Claude API IDs:

```
Claude Fable 5.2   global.anthropic.claude-fable-5-2
Claude Opus 5.6    global.anthropic.claude-opus-5-6
Claude Sonnet 5.6  global.anthropic.claude-sonnet-5-6
Claude Haiku 5.5   anthropic.claude-haiku-5-5
```

Claude Haiku 5.5 is the odd one out, with no `global.` prefix, so the Bedrock pipeline needs its own variable set to `anthropic.claude-haiku-5-5`. If the service later adds Claude Sonnet 5.6, that value does begin with `global.`.

A listed Bedrock ID is the model's ID on the bedrock-mantle endpoint. The exception is a model that Bedrock serves only on its bedrock-runtime endpoint, which shows its inference profile ID instead.